**Q: Mods in Claude Code run in a sandbox, so grabbing one from anywhere is fine?**

That belief is mistaken. Claude Code mods are not sandboxed, and Anthropic's guidance is direct: "install them only from sources you trust." A mod is a TypeScript function that hooks into Claude Code's actions, with the ability to rewrite a prompt or to block or retry a tool call. On Team and Enterprise plans, and on machines with managed settings, a built-in mod called `sec-default` loads first and is designed to stop user-installed mods from doing risky things. Anthropic's warning about trusted sources is stated for mods in general, with no exception by plan.